**SDK worker helpers exist in three languages**

SDK worker helpers, meaning `EnvironmentWorker` and the poller, claim work for a Claude Managed Agents (beta) `self_hosted` environment so that tools run on your infrastructure. Only the Python, TypeScript and Go SDKs include them. In Python the import is:

```python
from anthropic.lib.environments import EnvironmentWorker
```

The Java, Ruby, PHP, C# and Rust SDKs have no such helpers, so those teams write the worker in one of the three supported languages or run the `ant` CLI. Neither route is supported on Claude Models on Google Cloud (Anthropic managed).